Two product teams at a logistics company share one agent deployment, and Priya, who runs it, wonders what stops one team from posting messages into the other team's conversation by guessing its ID.

In the Tier 3 Kubernetes hosting example for the Claude Agent SDK, in Anthropic's claude-cookbooks repository, the gateway handles this. The gateway is the FastAPI service that routes each session to its own pod, and it enforces per-tenant session ownership. Each bearer token in `GATEWAY_TENANTS` maps to a tenant. Whichever tenant creates a session owns it, and any other tenant gets a 403. Priya gives each team its own token:

```bash
kubectl -n claude-agent create secret generic gateway-tenants \
    --from-literal=GATEWAY_TENANTS="$(openssl rand -hex 16):tenant-a,$(openssl rand -hex 16):tenant-b"
```

A session started with the `tenant-a` token then refuses requests that carry the `tenant-b` token. The tokens are only a static map, a stand-in for real credentials.